A lawyer's computer has been rebuilt, and she still has the saved copy of her Claude data from Office. A colleague suggests dragging those folders back to where Office keeps its files.

That will not work. The export made by the `claude-for-msft-365-install` plugin's scripts is, in its documentation's words, "relabelled for readability, not a path mirror." This holds for both the macOS and the Windows layout. The real locations of Claude Office add-in data are nested under salted hashes on macOS, and under `…\2\[n]\EBWebView\Default\` on Windows, so the tidy folder names in the export do not correspond to them.

The scripts deliberately do not write data back, and there are no published steps for loading an export back in. She should keep the export as her copy of the data.